A developer who wants to keep Claude API resources versioned as YAML files, or to work with the API more quickly from a terminal, can use Anthropic's command-line client. The same client also integrates natively with Claude Code. Its name is `ant`, usually written as the `ant` CLI, and its release date on Claude Platform was April 8, 2026.